The Enrichley plugin is operated entirely in plain language inside Claude. Two things cost nothing: quotes, and previews that fall within the user's free allowance. Before any paid search or enrichment run, the user reviews the quantity and the maximum credits and then confirms. When a prospect list is complete, the user downloads it from Enrichley.